To learn when an event in a Claude Managed Agents session finished processing, a client reads a timestamp carried on the event itself. The value is formatted as ISO 8601 and marks the completion of processing. That completion time arrives with events on the session's event stream, in the field named `processed_at`.